Wrong approvals worry Aisha, a product marketing lead, more than wrong rejections. A checker marks a launch-deck claim as supported and attaches a citation, and nobody looks again to see whether the citation really says that.

She can add a skeptic stage to a Claude Code dynamic workflow, the feature in which Claude writes a script that spawns and orders subagents. In the Claude Cookbook fact-check workflow, each claim that a verifier marked "confirmed" gets its own skeptic agent, which goes back to the cited source and tries to knock the confirmation down. The prompt wording is:

```text
3. SKEPTIC: for every "confirmed" verdict, one skeptic agent re-reads the cited
source and tries to refute the confirmation. If the skeptic finds the citation
does not actually support the claim, the verdict changes to "contradicted".
```

Only confirmations are routed to skeptics in this design.